**Three obstacles to adopting Claude Code**

Chapter 5 of Anthropic's guide on scaling agentic coding across an organization is titled "Avoiding common challenges to adoption." It starts from the premise that agentic coding tools, like any technology, can't be deployed successfully in a vacuum, and it gives three ways to sidestep common problems in a Claude Code rollout: avoid the "do everything" trap, overcome the context gap, and prioritize prompt engineering.

*The "do everything" trap.* The guide describes agentic tools as enthusiastic but not always supplied with enough context to be impactful. New users often hand them massive, unbounded tasks and get poor results. The remedy the guide proposes is test-driven development (TDD), in which tests are written before the code that must pass them. TDD gives the agentic coding tool guardrails and clear success criteria.

*The context gap.* This problem appears when a developer reports an issue in vague terms. Remarks such as "This isn't working" or "The button is too big" give the AI nothing to work with, and the guide links them to wasted iterations and frustrated debugging sessions. Its suggestion is to lean toward over-sharing context with Claude and to make feedback clear and actionable.

*Prompt engineering.* Many developers, the guide says, expect Claude Code to read their minds and are then frustrated by subpar results. It notes that, as with any AI agent, providing the right structure, contents and order is critical for optimal results. Its advice is to treat Claude like an engineer: check whether a teammate would understand exactly what the prompt asks for. If the teammate would not, the developer should anticipate the questions or requests for clarification that would come before work starts, and give Claude those details proactively.